**What a long offline period does to Remote Control sessions in Claude Code**

A machine running `claude remote-control` serves a Remote Control environment. If that machine is disconnected for long enough, the server removes the environment, every session in it ends, and there is no way to resume them. Claude Code reports the loss in the same terminal, leading with the number of sessions affected. With two lost sessions, the line reads `2 sessions ended while this machine was offline — the environment was cleaned up on the server and can't be resumed.`